**Step 2 of the test-driven development example in "Scaling agentic coding across your organization"**

Step 2 of the test-driven development example in the appendix (Chapter 08) of Anthropic's guide "Scaling agentic coding across your organization" is titled "Run tests (they should fail)". It executes the authentication test file that Claude Code wrote in Step 1, at a point when no implementation has been written:

```
pytest tests/test_auth_system.py -v
```

The guide gives the expected output as all tests failing with an ImportError or similar.